Some self-hosted Claude Managed Agents deployments on the `postgres` store backend run the `migrate` command as one database role and the servers as another. For every migration to give the servers' role its needed privileges, the name of that role has to be configured. A Kubernetes install takes the name in the chart value `migrate.grantTo`. Elsewhere it goes in `store.migrate_grant_to`, or in the environment variable `CMA_STORE__MIGRATE_GRANT_TO`, which is unset by default.